The term automated safety monitoring refers to systems, not people, that search for patterns of misuse across many Claude requests. Enterprise Frontier Safeguards (EFS), which is in beta, shapes two things about it. The data being analyzed is stored in your own cloud account, and any findings go to your team for review. No person sees your content at the automated step, and you can't add your own classifiers to it.